**Prompt cache reads cost 10% of the input price on every Claude model, don't they? That's the number I've always used.**

That figure holds for some models only. On Claude Opus 4.8 a cache read costs $0.50 per million tokens against a $5 base input price, which is 10%. On Claude Opus 5.6 and Claude Sonnet 5.6 the rate is 5%, and on Claude Fable 5.2 it is 2.5%.

Because the rate depends on the model, look yours up on the Pricing page at https://platform.claude.com/docs/en/about-claude/pricing. It carries the full Claude price list, and that list includes prompt caching rates and batch discounts. On the batch side, Batch API requests to Claude Opus 4.8 get a 50% discount on both input and output.